**I'm new to this. An error told me something isn't supported "when thinking is disabled" and said to "enable thinking", but I sent `between_tools`, not `disabled`. How should I read these messages?**

Claude API errors about the `"disabled"` and `"between_tools"` thinking types are 400 responses of type `invalid_request_error`, and two phrases in them need decoding.

"Thinking is disabled" includes `"between_tools"`, the type that Claude Sonnet 5.5 uses to turn thinking off. The message therefore applies to your request even though you never sent `"disabled"`.

"Enable thinking" refers to adaptive thinking. You can follow that advice by dropping the `thinking` parameter from the request or by sending:

```json
"thinking": {"type": "adaptive"}
```